Priya leads a small mobile games studio and wants to add a self-directed worker to the team's Claude Code plugin. She asks whether she has to write the whole definition by hand or whether a model can draft it from a description.

Both routes exist. The agent-development skill in the plugin-dev toolkit describes two methods for creating a plugin agent, which is an autonomous subprocess that handles complex, multi-step tasks.

Method 1 is AI-assisted generation. It uses a prompt pattern extracted from Claude Code, which begins:

```
Create an agent configuration based on this request: "[YOUR DESCRIPTION]"
```

The model returns JSON, which Priya would then convert to the agent file format with frontmatter.

Method 2 is manual creation: she picks the identifier, description, model, color and any tool restrictions herself, writes the system prompt and saves the file as `agents/agent-name.md`. The skill's workflow has her choose between them after defining the agent's purpose and triggering conditions.